**Claude Tag keeps jumping into conversations in our channel. I'm not an admin, so am I stuck with that?**

Probably not. The setting you want is **How Claude participates**, which controls when Claude replies to a channel's messages. Channel members can change it themselves, either from Slack or from the channel's Configure page. The one blocker is the scope's **Channel member edits** setting: if it's set to **Block**, members can't change participation and you'll need an admin to do it. Note also that **How Claude participates** exists only on channels. You won't find it on a workspace page or on the organization-wide Slack page, so it has to be adjusted channel by channel.